The Research Desk workshop app, the SEC agents sample for Claude Managed Agents in anthropics/cwc-workshops, is written with Next.js and TypeScript. It contains just one piece of Python: `edgartools`, which the agents use to read SEC filings. That Python code runs inside the agents' sandbox, not as part of the Next.js app.